**Decision guide: which control fits when managing Claude's Microsoft 365 connector**

Claude's Microsoft 365 connector offers controls of different scope. Pick the one that matches what you want to change.

| Goal | Control | How |
|---|---|---|
| Keep some capabilities and drop others | Individual tools | Click "Microsoft 365," then toggle the tool under Tool permissions |
| Use or skip the connector in one chat | Per-conversation toggle | Click "+" at the lower left of the chat window, hover over "Connectors," and toggle Microsoft 365 |
| Remove Claude's access | Disconnect | Follow the disconnect steps for your account type, at any time |

**Tool toggles suit a partial setup.** Someone who wants Claude to find documents but has no use for mail can leave document search on and turn email access off. The same Tool permissions list is where to look when a personal Microsoft account (available on Free, Pro, Max, and Ultra plans) shows no write tools, meaning the tools that send email, manage calendar events, and create or update files. Check that they are turned on there.

**The conversation toggle suits a one-off choice**, because it enables or disables Microsoft 365 for that specific chat.

**Disconnecting suits a full stop.** With a personal account, the permission you granted stays active in your Microsoft account until you remove it there, although Claude no longer reads or changes anything in that account.

Two limits hold whichever control you use. Claude can access only data that you can already see in Microsoft 365, so a SharePoint site you lack access to, or a private Teams channel you don't belong to, is out of its reach too. Claude also accesses Microsoft 365 only on your request, or when a scheduled task you set up needs it.